**Briefing: instrument settings and environmental conditions in ASM**

The Field Classification Guide in Anthropic's instrument-data-to-allotrope skill (bio-research plugin) treats instrument settings and environmental conditions as two categories when mapping data to the Allotrope Simple Model (ASM). They have different rules, but they share one field.

**Settings.** A configurable instrument parameter that affects measurement goes in `device-control-aggregate-document`, which the guide's hierarchy places inside each individual measurement document, beside the `sample-document`. An injection volume of 10 µL maps to `sample-volume-setting`, a wavelength of 254 nm to `detector-wavelength-setting`, and 1.0 mL/min to `flow-rate`. An exposure time of 500 ms maps to `exposure-duration-setting`, a gain of 1.5 to `detector-gain-setting`, and 80% illumination to `illumination-setting`.

**Environment.** Ambient or controlled conditions that affect measurement quality go in `device-control-document` or in technique-specific locations. Humidity, such as 45%, maps to `ambient-relative-humidity`.

**Temperature.** The right field depends on which temperature is reported:

- A temperature given as a device control setting, such as 37°C, uses `compartment-temperature`.
- A column temperature, such as 30°C, also uses `compartment-temperature`.
- An ambient temperature, such as 22.5°C, uses `ambient-temperature`.
- A sample temperature, such as 4°C, uses `sample-temperature`.
- An electrophoresis temperature, such as 26.4°C, has no field name listed in the guide and is technique-specific.

**What stays out.** Values that describe the physical instrument and don't change between runs are a separate category. A serial number (`equipment-serial-number`) or firmware version (`firmware-version`) goes in `device-system-document`.